Teams that keep their knowledge in Notion have an MCP server for it included in the marketing plugin from anthropics/knowledge-work-plugins, a GitHub repository published by Anthropic. Teams that use Confluence or Guru will see those two products named as other options rather than as included servers. The connector category that groups the three is Knowledge base, and its placeholder is `~~knowledge base`.